**I put my MCP Registry TXT record at `_mcp-registry.example.com` like a DKIM record and ran `mcp-publisher login dns` straight away. Signature error. What's wrong?**

The placement is wrong, and timing may be an issue too. DNS authentication for the official MCP Registry (in preview) follows SPF-style placement: the TXT record belongs on the apex of your domain, such as `example.com`. The registry doesn't see a record under a selector like `_mcp-registry.example.com` or `_mcp-auth.example.com`, so login fails with a generic signature error.

Add the generated record at the apex through your DNS provider's control panel. Propagation may take several minutes, so hold off on `mcp-publisher login dns` until the record has propagated. If you have rotated keys, delete the old TXT record from the apex as well, because a stale record gets tried first and makes verification fail.